**Q: So if the part is too big for our shop, Claude for Manufacturing kills the inquiry and that's the end of it?**

The inquiry survives. In the customer-inquiry-intake skill of Anthropic's Claude for Manufacturing plugin, a part outside the size envelope is a hard disqualifier, as are the wrong process entirely and a certification the plant does not hold. A hard disqualifier produces a no-bid recommendation with its specific reason before any questions go to the customer. The skill's reasoning is that "there is no point asking a customer five questions about a part the plant physically cannot make." What stops is only the automated sequence. The inquiry stays open, and the estimator can override the stop and proceed.